**Q: Zoom's CRM-Sample reads `data.call_logs` from the response, so that must be the up-to-date format for call data, correct?**

No. When the partner-built Zoom plugin for Claude reviewed the sample in its phone skill reference, `crm-sample-validation.md`, it labeled `data.call_logs` a legacy shape. The review found that the sample still mapped responses through that field, while the migration docs push toward the call history/call element shapes. It listed this among the contradictions and drift issues in https://github.com/zoom/CRM-Sample. For code based on the sample, the plugin's advice is to apply migration-safe normalizers for call history fields and to validate each endpoint payload against the current Zoom Phone API docs.